**Non-technical staff as builders**

Employees without technical roles created many of one department's Claude use cases, which Anthropic's case study treats as a proof point for the AI program's democratization thesis. That department's use cases included a virtual agent that keeps Tier 0 inquiries from reaching the service desk, a Skill that reviews policy monthly and surfaces regional compliance deadlines in time, and new hire data automation that ended five years of hand-copying from another software tool. The department was HR at Jamf, the Apple device management company.